Giving one more Claude API error code its own treatment takes two steps in the latest SDKs. First, find the identifier: the called method's doc comment shows the class or constant for every code it can return. Second, insert a branch for it above all broader branches, so that none of them catches the error first. To browse all existing codes rather than those of a single method, look up `ErrorDetails` in the API reference.